**Response headers Claude Code reads from a gateway**

`content-type`, `retry-after`, `x-should-retry` and `anthropic-ratelimit-unified-*` are the response headers that Claude Code reads from an LLM gateway, the service relaying its requests to an upstream provider. Claude Code uses them to detect stalled streams, to decide whether and when to retry, and to display usage limits. Besides these headers, the gateway should forward error response bodies without modification, because Claude Code's capability-rejection recovery needs to match the wording of the upstream's error.